Following the shutdown instructions for a podcast network's ad-scheduling connection, a developer reaches the part about revoking tokens and finds nothing labeled **Connect tokens** on the page in claude.ai. That missing section is a clue: this MCP tunnel dates from the research preview.

A research preview tunnel in claude.ai can be spotted by any of three signs on its page. It may carry a **Beta** badge, it may show **Beta token**, or it may lack the **Connect tokens** section altogether. Anyone whose tunnel matches should pause the Claude Enterprise removal steps and read the "Upgrading from research preview" guidance first. Checking the tunnel's page for these signs belongs at the very top of a removal plan, ahead of removing connectors or stopping the stack, because removing a tunnel is permanent.